**Making Claude Cowork remember how you like a task done**

Once a task such as an on-call handoff comes out the way you want, Claude Cowork can keep those standards for later runs. There are two ways: save the completed work as a new skill, or edit an existing plugin skill with your feedback. Plugin skills are meant as starting points for this kind of customization. To do it, tell Cowork something like "Make what we've done in this task so far into a skill, or edit the /standup skill with my feedback."